A genomics postdoc keeps his pipeline in a folder called `variants.app` on his Mac. When Claude runs the Snakemake workflow, it fails with `Operation not permitted`.

In Claude Science (beta), code run through **Run directly on this Mac** or remote control stays in a sandbox. The sandbox helps protect the Mac by blocking some file names that Mac apps use. Two fixes apply to Snakemake. First, he works from a project folder whose name doesn't end in `.app`, such as `variants`. Second, if the workflow has a `resources` folder, he changes the `shadow` setting from this line:

```
shadow: "shallow"
```

to this one:

```
shadow: "full"
```

The second change applies only to workflows that contain a `resources` folder.